Some requests to Claude Haiku 5.5 can be declined by safety classifiers, a behavior added since Claude Haiku 4.5. Preparing for this takes two steps. First, strip prompts of instructions telling the model to write out its reasoning. Second, add client-side handling for declined requests, because no server-side fallback is offered for this model. The value to check for in the Claude API response is `stop_reason: "refusal"`.